**A team member without the right role tries to approve**

Consider an employee who belongs to a Claude organization but holds neither its Admin role nor its Billing role, and has neither role anywhere else. Sent to approve an app's linked billing request (Claude Platform OAuth, beta), they see a page with no organization to pick, because approval requires one of those roles. Clicking the button back to the app delivers the app's `state` value to the redirect URI with `error=access_denied`.